A warehouse supervisor remembers discussing an hourly figure with a forklift operator during the interview, and he is about to type it into the offer from memory. The offer letter template in the job-post-builder skill of Anthropic's Small Business plugin asks for a check first. Its field reference, a table explaining the placeholders, describes `[ANNUAL SALARY OR HOURLY RATE]` as "Confirmed comp — verify with HR".

The Compensation section opens by stating the starting base salary, which may be either an annual salary or an hourly rate. It then gives the pay frequency, chosen from bi-weekly, semi-monthly or monthly, in accordance with the company's standard payroll schedule. The supervisor confirms the rate with HR, enters that figure, and keeps the one frequency that matches how the company pays. Until he has confirmation, the field can stay as a clearly marked placeholder.